An IT director at a school district learns that her scheduling system will probably be either moved unchanged or swapped for a purchased product. She wonders whether any further code analysis is worth running.

According to the code-modernization plugin's `modernize-assess` command, Rehost (move as is) and Replace (buy or adopt a product) change no code, so no build command applies. When Claude recommends either pattern, it is told to say so and to say what the analysis is still good for.

For Rehost, `map`, `harden` and the `preflight` build check show what the move must carry along. For Replace, `extract-rules` turns what the system does into the acceptance criteria a replacement is judged against. If the district buys a product, the director can hold each candidate up to those criteria, which come from the current system's behavior.